# Interview question and model answer: invoice extraction on Claude Sonnet 5

**Question.** A pipeline uses Claude Sonnet 5 at `low` effort with thinking disabled to pull fields from invoices. It has a tool that looks up vendor records. Only the first line item comes back with a normalized date, no invoice total is computed, and the lookup tool is rarely called. Explain each symptom and fix it.

**Model answer.** The first two symptoms come from literal instruction following, which is especially marked in Claude Sonnet 5 at lower effort levels. If the prompt asked for a normalized date on one item, the model does not silently stretch that rule to the rest, so the scope has to be written down. If the prompt never asked for a total, the model does not infer that one is wanted.

The third symptom follows from the thinking setting. With thinking off, Claude Sonnet 5 is less likely to reach for tools, and an application that relies on tool calls should add an explicit nudge to the system prompt saying when and how to use them.

All three fixes fit in a few lines:

```text
Normalize the date on every line item, not just the first one.
Add a field with the sum of all line items.
Look up the vendor record for each invoice before filling in vendor fields, because names printed on invoices are often abbreviated.
```

**What a strong candidate adds.** The literalism is an advantage in this setting. It yields precision, and Claude Sonnet 5 generally does better on structured extraction, on carefully tuned API prompts and in pipelines where predictable behavior matters.